**Restricting plugin servers or telemetry in a running Claude Desktop**

An administrator who cuts back plugin MCP servers or switches telemetry off through a bootstrap server, the endpoint that returns each user's configuration, sees the effect begin ahead of the restart on Claude Desktop 20.24353.0 or later. Users are prompted to restart anyway, as work in progress may retain server access until they do. For plugin servers, the early start covers additions to `deniedPluginMcpServers`, a first-time `allowedPluginMcpServers`, and removal-only edits to it, except when a new `managedMcpServers` entry awaits the restart. For telemetry, it covers `true` on `disableNonessentialTelemetry` or `disableEssentialTelemetry`.